**Q: I'd love my agent's digest to land in Slack every time it runs. What will launch-your-agent do when I tell it that?**

Once you name a delivery destination, the launch-your-agent skill has Claude name the connector route back to you: which MCP server is involved, which credential it needs in a Claude Managed Agents vault, and whether it can be wired today or becomes Next direction #1, the first planned follow-up. Slack and email both take real setup, including app creation, OAuth or a webhook, and a token stored in a vault. For that reason the default is to mock the connector in v0 and wire it for real in v1. If you want it done now, Claude goes ahead, after first pulling the latest connector docs.